**Five questions about structured outputs on Claude Platform**

*Why does the feature exist?*
Application code often reads Claude's answer and hands the values to another step. If a single expected field is absent, that next step can fail. Structured outputs hold Claude's response to a schema, a formal description of the fields and their types, so that code can parse the result.

*Is it one feature or several?*
There are two. JSON outputs, configured with `output_config.format`, set the format of Claude's response. Strict tool use, turned on with `strict: true` on a tool, guarantees schema validation on tool names and tool inputs.

*How does Claude learn what shape to return?*
For JSON outputs, the developer writes the structure down, either as a JSON schema or as a type in the application's programming language, and it travels with the request. To get a name and an email address out of a sales email, for instance, the developer describes those two fields. The answer arrives as JSON with those fields, inside the text content block of the response.

*Can a response ever miss the schema?*
Yes, in rare cases. On models later than Claude 5.5, a stop reason in the response can tell the application when this has happened. Claude 5.5 and earlier models have their own separate structured outputs guidance.

*Does it matter where the application calls Claude?*
The feature has stable status on all of these platforms:

- Claude API
- Claude Platform on AWS
- Amazon Bedrock, and Amazon Bedrock (bedrock-runtime)
- Claude Models on Google Cloud, in both the Anthropic managed and the Google managed form
- Microsoft Foundry